Aisha, a site reliability engineer, has started writing a translation layer so that her monitoring tool can display which Claude model handled a request and how many tokens it used. Her teams code in several languages, and she expects one mapping per language.

With OpenTelemetry tracing she may not need any. Claude SDK spans and Claude API spans (a span is one timed step with attributes) both use the OpenTelemetry GenAI semantic conventions. A backend that understands `gen_ai.*` attributes renders models, token counts and messages without custom mapping. What Aisha should check is whether her backend understands those attributes.

The language concern also goes away, because span names and attributes are the same across the official Claude SDKs. API spans are available on the Claude API only, and both halves were in beta as of October 13, 2026, so names and attributes can change between versions.